`opentelemetry-0_33` is the Cargo feature that adds OpenTelemetry spans to the Anthropic Rust SDK, the beta `anthropic` crate for calling the Claude API. Once it is enabled, the SDK emits one span per request to the OpenTelemetry tracer provider that your application registers.

```bash
cargo add anthropic --features opentelemetry-0_33
```

Setup steps appear under `telemetry` in the crate's reference at https://docs.rs/anthropic.